"Not found" is all a climbing gym's dormant newsletter script returns, and its new maintainer hopes that updating the library will revive it. The script calls `client.completions.create()` with `model="claude-2.1"`.

Two separate things are wrong. The `anthropic` Python SDK 1.x removes Text Completions, so the call must be ported to `client.messages.create()`. The 404, however, comes from the model: retired ones such as `claude-2.x` and `claude-instant-*` return it on any SDK version. A pinned model that is still served should be kept during the port. This one is not, so `claude-opus-5-6` gets the script running:

```python
message = client.messages.create(
    model="claude-opus-5-6",
    max_tokens=256,
    messages=[{"role": "user", "content": "Write this week's route update."}],
)
print("".join(block.text for block in message.content if block.type == "text"))
```

The model change should be announced clearly to the script's owners, and the completions-era prompt validated against `claude-opus-5-6`.